Yuki runs release engineering for a game studio. Her older workflows tell Claude what to do in two different ways: some give a plain instruction, and one uses a template with placeholders for the pull request number. She wants to know where each goes after the upgrade.

Both go into one input. In Claude Code Action v1.0, `prompt` replaces two deprecated v0.x inputs. For `direct_prompt` it is a direct drop-in replacement, so the key can be renamed. For `override_prompt`, the migration guide says to use GitHub context variables instead. A v0.x template line such as `Analyze PR #$PR_NUMBER in $REPOSITORY` becomes:

```yaml
prompt: |
  REPO: ${{ github.repository }}
  PR NUMBER: ${{ github.event.pull_request.number }}

  Analyze this pull request focusing on security vulnerabilities in the changed files.
```

The `${{ ... }}` expressions are the GitHub context variables that take over from the old placeholders.